An insurance-quote agent hops between carrier sites. Its executor ends every action the same friendly way, with a "Done!" message and a fresh screenshot, and the developer is about to reuse that helper for opening, switching, closing, and listing tabs.

Those four calls take a different shape. In the browser use tool (`browser_toolset_20260801`), a successful result for `new_tab`, `switch_tab`, `close_tab`, or `list_tabs` has `content` consisting of exactly one `browser_state` block, the structured inventory of open tabs. It has no text and no image, because the API writes the text Claude receives:

```json
{
  "type": "tool_result",
  "tool_use_id": "toolu_01WvHSbQVV9j5nWGvTmk4vNL",
  "toolset_name": "browser",
  "content": [
    {
      "type": "browser_state",
      "tabs": [
        { "tab_id": "tab-2", "title": "Quote", "url": "https://example.com/quote", "active": true }
      ]
    }
  ]
}
```

Failures are the reverse: ordinary error text in `content`, `is_error: true`, and no `browser_state` block.